"Sensitivity tables", as the `dcf-model` skill in Anthropic's financial-services repository uses the term, are simple 2D grids. Each has row headers, column headers and an ordinary Excel formula in every data cell. The skill tells Claude to write those formulas with openpyxl, the Python library it uses when generating a standalone .xlsx file. The term does not refer to Excel's "Data Table" feature, which is reached through Data → What-If Analysis → Data Table.